**C#: if I leave `Thinking` unset, does Claude Sonnet 5.6 skip it?**

*I figured omitting the field means "off."*

Omitting it means adaptive thinking. Claude Sonnet 5.6 uses adaptive thinking on every request, and you can't disable it. There are two ways to write the request, and both lead there:

- Leave the field out. It's `Thinking` in the C# and Go SDKs and `thinking` elsewhere.
- Send the adaptive type explicitly:

```json
"thinking": {"type": "adaptive"}
```

Claude Sonnet 5.5's off setting, `thinking: {"type": "between_tools"}`, isn't a way around this, because Claude Sonnet 5.6 answers it with a 400 error. If your C# code ran with thinking off before, move it to adaptive thinking at `low` effort.